The simplified plate-reader example in the instrument-data-to-allotrope flattening guide, part of Anthropic's Bio-Research plugin, turns each well in the ASM JSON into one CSV row. The field `plate-identifier` maps to `plate_id`, `well-location` maps to `well_position`, and the absorbance object is split into `absorbance` and `absorbance_unit`. Three wells of plate ELISA_001 flatten to:

```csv
plate_id,well_position,absorbance,absorbance_unit
ELISA_001,A1,0.125,mAU
ELISA_001,A2,0.892,mAU
ELISA_001,A3,1.456,mAU
```